# How to prepare a Claude Code session that you will leave alone

These steps suit a long task that you start in Claude Code before walking away from the keyboard.

1. **Sort your tool uses into rules.** Under the `permissions` setting, put the tool uses you trust in `permissions.allow`, so they are approved without a prompt, and the ones you never want in `permissions.deny`, which blocks them. Anything in `permissions.ask` triggers a prompt before it runs. Choose the starting permission mode for new sessions with `permissions.defaultMode`. Each of these keys is accepted in user (`~/.claude/settings.json`), project (`.claude/settings.json`), local (`.claude/settings.local.json`), and managed settings.

2. **Decide what a prompt should do while you are gone.** `permissions.denyInsteadOfPrompting` denies a tool call that would have waited on a permission prompt, so the unwatched session keeps working. Write it in your user file, or have your organization deploy it in managed settings. Project and local files are outside its scope.

3. **Arrange to be called back.** If you would rather respond than deny, `inputNeededNotifEnabled` gets you a push notification when Claude is waiting on you.

4. **Guard your other machines.** `isolatePeerMachines` has Claude Code ask you before Claude messages a session of yours on another machine.

5. **Keep the conversation intact.** Use `idleCompaction` to stop Claude Code from compacting a long conversation that you have stepped away from.

6. **Know where plans land.** If the task runs through plan mode, `plansDirectory` chooses where the plan files are written.

The four keys in steps 3 to 6 may go in any of the four settings files.